**I thought sending an event with `ant` always meant a YAML body on stdin. Is there a one-liner?**

There is: `ant beta:sessions:events send` has an `--event` flag that takes the event inline. With a Managed Agents session ID in `$SID`, send the message and then read the text of the session's events back with `list`:

```sh
ant beta:sessions:events send --session-id "$SID" \
  --event '{type: user.message, content: [{type: text, text: "Summarize X"}]}'
ant beta:sessions:events list --session-id "$SID" --transform 'content.0.text' -r --format json
```

The `--transform` value is a GJSON path that selects the text of each event's first content item. Watching live is a different pattern: open `ant beta:sessions:events stream` before the send, because the stream delivers only events emitted after it opens.